**Q: Isn't the Zoom plugin's Form Completion Assistant guide only meant for banks? The example is a loan application.**

No, the loan application is just the sample. The guide, part of the partner-built Zoom plugin in Anthropic's knowledge-work-plugins repository, names target scenarios in three sectors for co-browsing with the Zoom Cobrowse SDK. In financial services it lists loan applications, account opening forms, investment questionnaires and insurance claims. For healthcare it names patient intake forms, insurance enrollment, medical history questionnaires and telehealth registration. The e-commerce scenarios are complex checkout flows, B2B order forms, subscription sign-ups and custom product configurators. Each sector gets four examples, so financial services makes up only a third of the list.